Anthropic's safety checks can end a turn with a `session.error` event in a Claude Managed Agents (beta) session with async tools. That error isn't a stop, so the usual rule that scripts stay open after most stops doesn't cover it. The server ends the thread's scripts and closes their calls. In a self-hosted sandbox, a worker can still run a call that the server closed, so don't rely on the close to prevent an action there.